A spinner reading "Working..." appears in a genealogy app the moment its agent sets up a bulk transcription of parish records, yet nothing seems to happen for some time. The app is treating "exists" and "executing" as one state.

For a dynamic workflow run in Claude Managed Agents (beta), a multi-thread job that an agent starts for work with many pieces, these are separate events. `workflow_run.created` announces the run. `workflow_run.status_running`, whose payload is the `workflow_run_id`, means the run is running. It is sent when the run starts to execute, which can be a while after `created`.

The fix is to show "Waiting to start" on `created` and switch to the spinner on `status_running`. The app shouldn't assume that `status_running` is the first status event, since a run that is idle (paused) from the start might get `workflow_run.status_idle` first.